Subtitle cleanup at a video studio runs on three models: Claude Opus 5, Claude Haiku 5.5 and Claude Sonnet 5.5. An engineer wants all three to fix punctuation with no reasoning up front, using one shared config that also sets effort above `high`.

That config needs two changes. First, the Messages API value that turns off thinking differs by model:

| Model | `thinking.type` |
| --- | --- |
| Claude Opus 5 | `disabled` |
| Claude Haiku 5.5 | `disabled` |
| Claude Sonnet 5.5 | `between_tools` |

Second, each of these three turns off thinking only at `high` effort or lower, so the effort setting has to come down.

With `between_tools`, Claude Sonnet 5.5 skips up-front thinking, but progress updates still arrive as thinking blocks. Moving clouds won't loosen the rule: it is the same on the Claude API, Amazon Bedrock, Claude Platform on AWS, Google Cloud and Microsoft Foundry.